**Q: My app has to create, update and delete Zoom meetings predictably. I figure the Zoom MCP server handles that, since it deals with meetings. Correct?**

That isn't a safe assumption. The zoom-mcp skill in the Zoom plugin for Claude says that when a task requires deterministic meeting CRUD (create, read, update, delete), you should use the plugin's REST API skill instead of assuming those operations exist on the current Zoom MCP surface.

Zoom's hosted Model Context Protocol (MCP) server is currently centered on other work: semantic meeting search, meeting asset retrieval, recording resource retrieval, and Zoom Docs creation from Markdown. An app that must reliably create, update and delete meetings should therefore be routed to the REST API skill.